Paging code copied from the Compliance API's chat endpoints to its Activity Feed keeps the same parameter names while the ordering flips. Chats and chat messages begin with the oldest item; activities begin with the newest, which makes each next page of activities an older one. The endpoint's sort order is what fixes the movement in time, and moving to the next or previous page is the only job of the cursors `after_id` and `before_id`.